**We pinned the Anthropic Go SDK a while back and rarely upgrade. The Claude Managed Agents session tool runner respects denials on any version, doesn't it?**

That assumption doesn't hold. An older session tool runner can run a tool call that was denied, so use the latest Go SDK with it. The runner is the beta helper created by `client.Beta.Sessions.Events.NewToolRunner`, and its job is to execute allowed custom tool calls and send their results to the session. Because it calls your Go tools, a denied call that slips through an older runner executes your code despite the denial. The module installs with:

```bash
go get github.com/anthropics/anthropic-sdk-go/v2
```

Check which version your project has pinned and move it to the latest release before relying on the runner.